The Claude SMB Tour was a series of free, half-day workshops run by Anthropic and its build partner Tenex over the six weeks after the launch of Claude for Small Business, a Claude Cowork plugin. It stopped in Chicago, Tulsa, Dallas, Hamilton Township in New Jersey, Baton Rouge, Birmingham, Salt Lake City, Baltimore, San Jose and Indianapolis, according to Lina Ochman's article of September 10, 2026.